The **Issuer URL** field is where an audience clash between two authorization servers gets fixed in Claude Tag's **Federated agent access**. When the **Connect an authorization server** dialog reports "That address is already a connected authorization server's audience", enter the issuer identifier that the new server publishes. If the server connected earlier holds that identifier by mistake, remove that server and connect it again, this time with its own issuer URL instead of its old audience.